**What does "directional" mean next to the per-round scores in a hill-climbing report?**

It marks a run with no held-out set. When you iterate on a Claude-powered app against a small eval, or against a cross-case metric such as ranking, the data isn't split into train and test. The whole set is scored each round, including cases whose transcripts were read to design the changes. Per-round scores from that setup should carry the label directional.

The label doesn't make the scores worthless. An improvement that holds across reps, the repeated runs of each prompt, is real signal. But without cases that stayed unread, the headline is a number to iterate on and not a number to publish.